**Q: I upgraded from Claude Fable 5.1 to 5.2 and kept my config. I lowered effort to get shorter answers, but they're about the same length. What should I be changing?**

Change the prompt. On Claude Fable 5.2, and equally on Claude Mythos 5.2, the effort parameter barely affects how long replies are, so length and tone are best steered through your instructions. Two other things deserve a look. First, don't inherit the Claude Fable 5.1 settings: run an effort sweep, trying the levels against your own evals. Second, whenever you use `high` effort or above, give `max_tokens` a large value, because it is a hard limit on total output, meaning thinking and response text combined.